Two colleagues at an architecture practice each hold half the picture after a security scare. One runs the servers that let Claude search project drawings, and the other manages the organization's settings in Claude. Neither can say alone whether every credential is legitimate.

The check of an MCP tunnel in Claude Enterprise divides the job between exactly these roles. The engineer who runs the tunnel stack produces the expected list: the certificate authorities (CAs) that should be on the tunnel, identified by fingerprint. The engineer hands that list to an Owner (Owner or Primary Owner).

The Owner then opens the tunnel's page, compares the entries under **Certificates** with the engineer's list, and checks each token as well. A certificate or token counts as unknown when no cluster or host uses it and no Owner recognizes it.